`azure-inference-worker` is an example Anthropic federation rule that lets one Azure managed identity exchange its v2.0 Microsoft Entra token for a Claude API access token. It points to a federation issuer through `issuer_id`, checks the audience, object ID and tenant ID, and targets a service account. The `600` applies to the Anthropic access token that comes back.

```json
{
  "name": "azure-inference-worker",
  "issuer_id": "fdis_...",
  "match": {
    "audience": "<APP_ID>",
    "claims": { "oid": "<object ID>", "tid": "<TENANT_ID>" }
  },
  "target": { "type": "service_account", "service_account_id": "svac_..." },
  "workspace_id": "wrkspc_...",
  "oauth_scope": "workspace:developer",
  "token_lifetime_seconds": 600
}
```